An instruction that concerns only API code, meaning files matching `src/api/**`, has no use while Claude Code is working elsewhere in the repository. To stop such an instruction from occupying context during those other tasks, it can be written as a rule that loads only when files matching the pattern are touched. Claude Code provides this scoping through `paths:`. Anthropic's article on steering Claude Code (June 18, 2026) lists an API-specific rule lacking it among the setups worth reconsidering.